### Checking on a session with a single request

To see which events a Claude Managed Agents session has produced, a Python script can poll: it asks for the events and reads the response, with no live stream involved. The request needs the session's ID as `session_id`, and the events come back under `.data`. The Anthropic SDK method for this is `client.beta.sessions.events.list`.

```python
events = client.beta.sessions.events.list(
    session_id=session.id,
)
for event in events.data:
    print(f"{event.type}: {event.id}")
```